A status table row in `/claude-api hillclimb`, the eval improvement loop for Claude-powered apps, describes one round. It opens with the round number and a one-line description of the change, then gives quality (test and train scores), performance (s/turn, out toks, tool calls) and cost (`$/run`, spend). The baseline occupies round 0.

```
| round | change (one line) | test | train | s/turn | out toks | tool calls | $/run | spend |
```